**Briefing: Anthropic's stated outlook for Claude Academy (August 2026)**

Claude Academy is Anthropic's collection of educational tools for learning to use AI effectively, made up of courses, tutorials and use cases. On August 20, 2026, Anthropic published "Anthropic's approach to teaching and learning AI," a post explaining why it was launching Claude Academy and how its own teaching practice shaped it. The post closed with a look ahead.

**The belief.** Anthropic wrote, "We believe that Claude can be a tremendous learning partner." Earlier in the post it illustrated the idea: a learner facing a dense explanation could ask Claude to draw a diagram of it, or prompt for a socratic discussion or an interactive explainer.

**The plan and the caveat.** The company said it had "big plans" to fully realize that vision inside Claude Academy. In the same sentence it acknowledged that "there's still a lot of work ahead of us," so the vision was presented as unfinished at the time of writing.

**The expectation.** Anthropic tied future development to model progress. It anticipated that new opportunities for personalized and interactive learning would emerge as Claude becomes more capable. This fits another statement in the post, where Anthropic said it believed that the Claude Academy experience of that day was "the most rigid it'll ever be."

**The role of users.** Anthropic also said it was excited to partner with its users to shape the future of Claude Academy.